**Q: If I give the Statsig connector for Claude write access, does it skip our project's review requirements and just push changes?**

No. Write access lets the Statsig connector for Claude create resources and make authorized configuration changes, but the Statsig project's permissions and review requirements still apply to that work. Updates and sensitive operations also require confirmation. In practice, a change requested through Claude has to be permitted for the access you authorized, has to satisfy whatever review the project requires, and has to be confirmed if it is an update or a sensitive operation.